`messages_changed` is a type of `diagnostics.cache_miss_reason` in Claude Messages API responses, the field that explains an incomplete prompt cache reuse. It means that `model`, `system` and `tools` all match the previous request's, while `messages` differs in an earlier entry instead of only having new entries appended. The previous request is the one named by `diagnostics.previous_message_id`.

```json
{
  "type": "messages_changed",
  "cache_missed_input_tokens": 1800
}
```